An upgrade of self-hosted Claude Managed Agents replaces `docker-compose.yml`, and the credential edits in the old file don't carry over. Those edits are the variable names that you added to the `environment:` list of the `cma-server` service, and the lines that you added to `x-server-mounts` for credential files. Repeat both in the new release's `docker-compose.yml`, and do so before you start the new release's stack.